To tell the Claude API which federation rule's workspaces to list, a caller writes the rule's ID into the URL path. In `GET /v1/organizations/federation_rules/{federation_rule_id}/workspaces`, that ID fills the one placeholder, a string path parameter called `federation_rule_id`. The beta List Federation Rule Workspaces endpoint has no other path parameter, so each request concerns exactly one rule.